"I changed the intro length and the agent's note still says 30 seconds," a producer reports about a podcast-editing tool. The developer finds that the Save button always sends the same request that first added the note, with the same path and new text.

That request is the create call for memory stores, the beta Claude Managed Agents feature that keeps information between sessions. Create, `POST /v1/memory_stores/{memory_store_id}/memories`, does not overwrite an existing memory. Changing one takes the update endpoint, `POST /v1/memory_stores/{memory_store_id}/memories/{memory_id}`, which identifies the memory by its ID.

So the tool should keep the ID from the first save and use it afterward. In the Python SDK, with `mem` as the saved memory and `store` as its store:

```python
client.beta.memory_stores.memories.update(
    mem.id,
    memory_store_id=store.id,
    content="Intro music runs 15 seconds.",
)
```